**The seat purchase prompt when inviting a member to Claude Enterprise**

The seat purchase prompt appears on a Claude Enterprise plan when someone invites a new member and no seat is available. It asks the inviter to purchase one. This means a seat can be bought while adding a member, in addition to the standard purchase flow in Organization settings > Organization and access.